The maintainer of an open-source Model Context Protocol (MCP) client remembers that the `2025-11-25` specification included a way to start a request and pick up its result afterward. Planning next quarter's work against the draft specification, she looks for that capability in the core protocol and cannot work out where it went.

What she remembers is tasks, the experimental feature proposed in SEP-1686 (created on 2025-10-20), which gives a request a task ID for querying state and results. The draft specification moves tasks out of the core protocol and into an extension with this identifier:

```
io.modelcontextprotocol/tasks
```

That extension is defined by SEP-2663. For work that targets the draft, SEP-2663 is the proposal to read, while SEP-1686 remains a historical record of the earlier experimental design.